# Troubleshooting: an expected Compliance API activity is missing

Some gaps in the results of `GET /v1/compliance/activities`, the Compliance API's activity feed, are by design. Before assuming a fault, confirm that you paged until `has_more` was `false`, then check these cases.

**A member has a skill in their Claude app, but there is no `claude_skill_downloaded`.**
That type covers only explicit downloads of a skill's files to the member's device. Three actions qualify: the Download action in Claude, saving one file from the skill viewer, and an install the member asked one of their Claude apps to perform. A background sync to the apps, a view of the skill in the app, or a service reading the skill for the member leaves no such record.

**Members received a new skill version, but `claude_skill_served_version_updated` never appeared.**
This type tracks the served version, meaning the version members get. It is recorded when an administrator or the owner chooses a version, a saved version becomes served, or an accepted library submission is published into the skill. If the version was served as soon as it was saved, look for `claude_skill_version_created`, which may be the only entry.

**A Claude Security API token has a creation entry and no revocation entry.**
`claude_security_access_token_created` and `claude_security_access_token_revoked` log a user creating and revoking a personal access token. Some revocations go unrecorded, such as those made outside Claude Security, so a missing entry does not prove that the token is still valid.

**An in-app survey ended with no `claude_survey_closed`.**
Only an organization admin closing the survey ahead of its end date produces that type. Reaching the end date produces no event. The launch still appears as `claude_survey_created`, and a later permanent deletion of the closed survey and its responses appears as `claude_survey_deleted`.